**I'm calling Claude through Amazon Bedrock and something's broken. Do I open a ticket with Anthropic?**

Send it to AWS instead. Customer support inquiries about Claude in Amazon Bedrock are handled on the AWS side, and you have two ways in. You can contact AWS Support, or you can reach out to your AWS account manager. Anthropic makes Claude, so it's a natural first guess, but when you use Claude in Amazon Bedrock, those two AWS channels are the contacts for support questions. If you would like help from other users as well, AWS re:Post is the place for community-based support.